**Which Python package does the Claude Cookbook's RAG example use to reach the MongoDB database?**

It uses `pymongo`, also written PyMongo. The Claude Cookbook tutorial "How to build a RAG system using Claude and MongoDB" (March 6, 2024) calls it a Python toolkit for MongoDB that enables interactions with a MongoDB database. That database matters because the tutorial's chatbot is a retrieval-augmented generation (RAG) system, in which Claude answers from context retrieved out of MongoDB. PyMongo is the first name in the notebook's install command:

```
%pip install pymongo datasets pandas anthropic voyageai
```

The remaining four packages cover datasets, data processing, Claude access and embeddings.